**Q: When did Anthropic launch a browsable directory of apps that plug into Claude?**

Anthropic introduced it on July 14, 2025, in an announcement titled "Discover tools that work with Claude." The launch was a new directory of tools that connect to Claude, and Anthropic said that users could explore those tools and try them with a single click. The links between Claude and outside tools are called connectors. The announcement, filed under the Claude apps product, summed up the idea in one line: "Browse and connect Claude to your favorite apps and tools with one click."